**Q: New to this plugin. How is Claude meant to work out which Schwab alerts are still open?**

It uses `schwab-as-list-alerts`, which gives each alert's subject, type, priority, status, reply type and date. The Schwab read rules in Anthropic's Claude for Financial Advisors plugin say this is all a read needs. An alert counts as open in either of two cases: its status is New, or its reply type asks for action.

Schwab also has a service-request status feed. That feed only reads, so the rules allow Claude to use it. The tool to keep out of routine reads is `schwab-as-list-alert-details`, since it marks the alerts it returns as viewed.